**Q: I'm passing my Claude Agent Skill around the team next week. What should I ask people?**

Three questions cover it:

1. Does the Skill activate when expected?
2. Are the instructions clear?
3. What's missing?

Alongside the questions, observe how your teammates actually use the Skill once you've shared it. Then incorporate what you learn, with the aim of addressing gaps that your own usage patterns left uncovered.

If the answer to the first question is no, look at the `name` and `description` in the Skill's metadata. Claude uses those two fields when determining whether to trigger an Agent Skill for the current task, so they should clearly describe what the Skill does and when it should be used.